The engineers behind a real-estate listing assistant routinely rewrite old chat turns to correct prices, and they want to know which model upgrades would start rejecting those conversations.

The relevant behavior is the Claude API's preserved-thinking (history-editing) check. It returns a 400 when the system prompt, tool list or an earlier message changed after a `thinking` block in the request was produced. The check concerns Claude Fable 5.2, Claude Mythos 5.2, Claude Fable 5.1, Claude Mythos 5.1, Claude Opus 5.6, Claude Sonnet 5.6 and Claude Opus 5.5, and it also covers Claude Sonnet 5.5 thinking blocks.

Every account is subject to it on Claude Fable 5.2, Claude Mythos 5.2, Claude Opus 5.6 and Claude Sonnet 5.6. The same holds for Claude Mythos 5.1 on the Claude API, Vertex and Foundry. Elsewhere the 400 is certain with `prefix_mismatch_behavior` set to `"error"` and possible when it is unset.